**Q: Which compliance event fires when one Claude Code Security scan run gets archived, as opposed to the entire project?**

Look for `claude_code_security_scan_run_updated`. The Compliance API endpoint `GET /v1/compliance/activities` returns it as a `ClaudeCodeSecurityScanRunUpdated` object, and it records that a single scan run was archived, unarchived, or resumed after a billing pause.

Its `action` field holds the state change applied to the run and can take six values: `"archived"`, `"created"`, `"migrated"`, `"resumed"`, `"unarchived"` or `"unspecified"`. Write your handler to accept all six, not only the archive, unarchive and resume cases. Archiving a whole scan project is a separate activity type, `claude_code_security_scan_project_updated`, so check `type` before interpreting an `"archived"` action.